The `thinking` parameter of a Claude API request belongs to what the prompt cache stores, since thinking settings are part of the cached prompt. Rolling Claude Opus 4.6 or Claude Sonnet 4.6 back from adaptive thinking (`"adaptive"`) to extended thinking (`"enabled"` plus a fixed `budget_tokens` budget) alters those settings. The next request is a cache miss as a result. The original migration to adaptive thinking causes a miss on its first request for the same reason.